**Can I manage who belongs to an Anthropic Workspace with Terraform, and what do I have to fill in?**

Yes. The Anthropic Terraform provider, installed from the source address `anthropics/anthropic`, has a resource called `anthropic_workspace_member` that represents one user's membership in a Workspace. It takes three arguments, all of them strings and all of them required: `user_id` identifies the User, `workspace_id` identifies the Workspace, and `workspace_role` sets the role that the new member holds.

```terraform
resource "anthropic_workspace_member" "example_workspace_member" {
  workspace_id   = anthropic_workspace.example_workspace.id
  user_id        = "user_01WxYzAbCdEfGhJkMnPqRsTu"
  workspace_role = "workspace_admin"
}
```

Keep in mind that the provider is public beta, pre-release software, and Anthropic warns that breaking changes may require updates to your configuration.